**Q: Which model does Claude use when I go from typing to talking? I bounce between the two a lot during the day and don't want to reset things every time.**

Voice mode in the Claude apps defaults to the last model you used in text chat. Anthropic described this behavior in its July 23, 2026 update, and said it lets you move between voice and text without starting over. If you want a different model for the spoken part, you can change it from the model picker, including in the middle of the conversation.